A data analyst set up Python for Anthropic's API some time ago and is unsure whether her installed library is new enough for the document-generation notebooks she just downloaded. The Skills cookbook in anthropics/claude-cookbooks needs Anthropic Python SDK version 2.0.0 or later. She can print the installed version with the check its CLAUDE.md provides:

```bash
python -c "import anthropic; print(f'SDK Version: {anthropic.__version__}')"
```

If the number is below 2.0.0, she upgrades:

```bash
pip install "anthropic>=2.0.0"
```

After upgrading she must restart the Jupyter kernel, as the cookbook instructs. The version matters because in SDK 2.x the Skills and Files APIs are generally available as `client.skills` and `client.files`, and the cookbook's examples download generated files with `client.files.download()`.